**Immersive and Camera modes in Zoom's Layers API use different browser engines and coordinate units, right?**

Right. The Zoom plugin's Layers API reference (anthropics/knowledge-work-plugins) separates the two Zoom Apps SDK modes on three technical points. Immersive Mode, which covers the entire meeting view, runs in a standard WebView, renders on-screen and uses CSS pixels. Camera Mode, which covers only the user's camera, runs in CEF (Chromium Embedded Framework), renders off-screen (OSR, for Off-Screen Rendering) and uses raw pixels relative to `renderTarget`, the area it draws into. When moving layout code from one mode to the other, keep in mind that the coordinate space differs between them.